**Post-mortem: a travel assistant's eval that scored well and missed broken conversations**

This illustrative incident concerns a multi-turn travel assistant built on Claude. Its eval (test inputs, a runner script and a grader) reported high scores while users kept receiving wrong itineraries.

**Finding 1: nobody chose what to grade.** With conversational inputs, a team has to decide early whether the score applies to the final response only, to every assistant turn separately, or to the complete trajectory. Here the grader scored turns separately because it was written that way, not because anyone asked for it.

**Finding 2: per-turn scores hid the failure.** In one transcript the assistant picked the wrong city in turn two. Its later hotel and train suggestions were sensible for that city, so each was marked good, although the conversation was a failure. The eval now grades the conversation outcome, which is the default; per-turn grading is reserved for cases where someone explicitly wants it.

**Finding 3: runs could not be repeated.** The assistant queried a live search index of hotels, and results shifted between runs. A flow that depends on live external state needs fixtures or a test instance to be reproducible. The dependency should have been recorded at the start, since the availability of fixtures shapes every later design decision.

**Finding 4: the report had blind spots.** Responses passed through a streaming proxy that did not surface `model`, `usage` or `stop_reason`. Without them the report could neither derive cost nor flag truncated answers. The remedy was a small additive change to the proxy's final event, after which the runner recorded all three fields for each case.